**Sending a version, beta values or workspace ID when listing batches**

An API version string, a list of beta values and a workspace ID can each travel as a header on a request that lists Message Batches on the Claude API. The version goes in `anthropic-version` and the workspace ID in `anthropic-workspace-id`, both strings, while an array of `AnthropicBeta` values goes in `anthropic-beta`. All three are optional for List Message Batches, which is `GET /v1/messages/batches` in the beta API reference.